**How to prepare a cluster and install the cma-sandboxes Helm chart**

The `cma-sandboxes` chart from the anthropics/anthropic-cli repository installs a dispatcher, sandbox objects and NetworkPolicies, but it creates none of the things in steps 1 to 5. Complete those before running Helm.

1. Install the Agent Sandbox controller and its resource types. You can use the GKE add-on, or the upstream controller together with its extensions.
2. Provide nodes that run gVisor. Unless the cluster is EKS, also provide the RuntimeClass that names those nodes.
3. Confirm that the cluster's CNI, its network plugin, enforces NetworkPolicy.
4. Create the namespace and label it `pod-security.kubernetes.io/enforce=restricted`.
5. Inside that namespace, create the environment Secret, the dispatcher's TLS Secret and the CA ConfigMap. The chart refers to them by name through `environment.secretName`, `tls.secretName` and `tls.caConfigMap`. The environment key and private keys stay out of your values file, because no chart value holds them.
6. Render the chart to inspect the manifests, then install it with the same arguments. The chart is pulled from an OCI registry.

```sh
helm template cma oci://us-docker.pkg.dev/anthropic-public-registry/sandboxes/charts/cma-sandboxes --version <version> --namespace cma -f my-values.yaml
helm install cma oci://us-docker.pkg.dev/anthropic-public-registry/sandboxes/charts/cma-sandboxes --version <version> --namespace cma -f my-values.yaml
```

In these commands the release and the namespace are both called `cma`, `<version>` is the chart version, and `my-values.yaml` holds your settings. The namespace passed to `--namespace` is the one you labelled in step 4.